To start receiving a plan's monthly Claude API credits, a subscriber picks a destination Claude Console organization and links it, an action that also accepts the program terms. Team plans do this on claude.ai at **Organization settings > Billing**, while Max and Ultra plans use **Settings > Billing**; in both cases the choice sits in the **API credits** section. The option is hidden from subscribers who aren't eligible, so a person who believes it is missing by mistake should contact support.